# A conversation before the key goes on

Two engineers plan to attach a customer-managed encryption key (CMEK) to a workspace on Claude Platform. Their company does not offer Enterprise Frontier Safeguards to its customers.

**Noor:** Can I attach the key today?

**Tomas:** Two things come first, or Anthropic can refuse it. The Compliance API has to be on, and Anthropic has to have approved us for Access Transparency, the feature that records its personnel's views of our covered content.

**Noor:** Where does the approval come from?

**Tomas:** Enterprise Frontier Safeguards and Enterprise Data Controls include it. An organization without either asks its Anthropic account representative. Being approved doesn't switch Access Transparency on, though.

**Noor:** Attaching the key does that?

**Tomas:** For one workspace, the one that gets the key. That rule holds on Claude Platform, Claude Platform on AWS and Claude Models on Google Cloud (Anthropic managed). It would be overridden if we offered Enterprise Frontier Safeguards to our customers, because that case is checked first.

**Noor:** Our research workspace has had a key for a while, so it must be covered.

**Tomas:** Not necessarily. With a key that is already attached, Access Transparency might not be on. Our account representative is the one to ask.

**Noor:** And to read the events, I'll use the Admin API key we already have.

**Tomas:** Only if it was created after the Compliance API was turned on. An older Admin API key can't read the Activity Feed. Create a new one afterward, or use a Compliance Access Key, which also works.